**Deleting a build folder on a USB drive without a Claude Code prompt**

Suppose you work in `/Volumes/USB`, run Claude Code in Manual mode (config value `default`), and have allowed `Bash(rm *)`. Normally `rm -rf build` still triggers the mounted drive prompt, since it resolves to `/Volumes/USB/build`. The same command goes through with no prompt when the session was launched like this:

```bash
export CLAUDE_CODE_DISABLE_MOUNTED_DRIVE_RM_PROMPT=1
claude
```

A session started with `CLAUDE_CODE_DISABLE_MOUNTED_DRIVE_RM_PROMPT` at `1` no longer shows that prompt for whole drives, `/Volumes/USB` included, or for the rest of the mounted drive paths that would otherwise trigger it.